**Q: Stopping the treatment and leaving the trial are two separate things in Anthropic's clinical-trial-protocol skill, correct?**

Correct. The skill in the anthropics/healthcare GitHub repository tells Claude to generate protocol Section 7, Study Intervention Discontinuation and Participant Discontinuation/Withdrawal, in three subsections with a target of 80 lines. Section 7.1, Discontinuation of Study Intervention, covers a participant who stops receiving the intervention but continues in study follow-up. Section 7.2, Participant Discontinuation/Withdrawal from the Study, covers a participant who withdraws completely and has no further participation. The third subsection, 7.3, deals with participants who are lost to follow-up. Someone who stops taking the study drug but still attends scheduled visits falls under 7.1.